**Design note: routing Compliance API alerts to the person who can act**

An alert helps only when it reaches someone able to fix the cause. This scheme for a Claude Compliance API integration sorts failures by owner.

*To whoever issues keys.* A 403 with `error.type` set to `permission_error` can report a missing scope. Forward the message as it stands, because it lists the scopes that the key holds and those that would be accepted, for example:

```text
Missing required scopes. Got: ['read:compliance_activities'] Needed one of: ['read:compliance_user_data', 'read:org_audit']
```

The same person receives any 400 whose `error.details.error_code` is `api_key_not_restricted_to_organization`. That code arises in a linked Claude Console organization with Enterprise Frontier Safeguards. The action is to create a new Console Admin API key in the affected organization and resend; the new key is restricted to that organization.

*To whoever owns the resource.* A 409 Conflict says that the request does not fit the resource's current state. The owner resolves the conflict, for instance by detaching child resources, and the retry follows that change.

*To the client's own retry logic.* Statuses 502, 503, 504 and 529 are transient, so the client retries them with exponential backoff, lengthening the wait each time, unless the `x-should-retry` response header is `false`. For a 500, the client consults `x-should-retry` before making any retry. Keep three cases out of the generic backoff path, since they are exceptions to the 502/503/504/529 rule: local sessions temporarily unavailable, a delete not run, and Security posture errors.